At the Atlassian gateway, `api.atlassian.com`, the destination site is picked by a cloud ID inside the request path. Claude Tag therefore won't save a connector on that host unless the connector has prefixes for a single site. An admin can look up the needed ID at `https://<your-site>.atlassian.net/_edge/tenant_info`. The field that must be filled in, despite the optional label it carries in the custom connector form, is **Path prefixes**.